**I thought the cache lifetime was a per-request setting on the Claude API. Is it really possible to vary it by block?**

Yes, with explicit `cache_control` markers on individual content blocks, which are the only way to get per-block TTLs. Automatic caching (the top-level field) creates a single breakpoint, so it can't assign one block 1 hour and another 5 minutes.

Order matters: entries with the longer TTL must appear before shorter ones, so any 1-hour entry has to precede every 5-minute entry.

```json
"system": [
  {"type": "text", "text": "<long-lived instructions>",
   "cache_control": {"type": "ephemeral", "ttl": "1h"}},
  {"type": "text", "text": "<short-lived context>",
   "cache_control": {"type": "ephemeral"}}
]
```

The second marker has no `ttl`, so it gets the 5-minute default. Swapping the two lifetimes would break the ordering rule.